An animal shelter's volunteer has one adoption-day graphic in Canva and needs versions of it for three different social networks by the evening. Redoing it by hand for each network is the part she dreads.

The Canva plugin for Claude has a resize skill for this job. It resizes a design for Facebook, Instagram and LinkedIn in one step. The plugin's listing says the skill handles all major social platforms in parallel with exact pixel specifications. The volunteer asks in plain language; the example prompt in the listing is "Resize design DABcd1234ef for all social media platforms", in which DABcd1234ef points to the design to be resized. Before any of this works, the plugin has to be installed and connected to the Canva MCP server, which it requires.